# Worked example: name collisions when adding Claude Code marketplaces

Priya runs Claude Code v2.1.290 and has one plugin marketplace registered. She added it from a `github` source, `acme/x-tools`, and its `marketplace.json` sets `"name": "xt"`. A colleague then publishes a second, unrelated marketplace and tries three names for it. Priya runs `claude plugin marketplace add` for each.

**Attempt 1: `xt`.** This name is already in use on Priya's side. Claude Code allows a user one registered marketplace for each `name`, so two marketplaces called `xt` can't be registered together.

**Attempt 2: `acme-x-tools`.** No registered marketplace carries this name, yet the command downloads the marketplace and then refuses it:

```
Can't use the marketplace name "acme-x-tools"
```

The reason is the download folder. Claude Code fetches a GitHub marketplace through a folder named `<owner>-<repo>`, regardless of the name in the marketplace's own file. For `acme/x-tools` that folder is `acme-x-tools`. As long as the first marketplace stays registered under a name other than `acme-x-tools`, a different marketplace can't take that name. The check exists in v2.1.290 and later.

**Attempt 3: `claudeai-x-tools`.** The colleague's marketplace is not hosted on claude.ai, and only marketplaces hosted there may use the `claudeai-` prefix. The command refuses it:

```
Cannot add marketplace "claudeai-x-tools": names starting with "claudeai-" are reserved for marketplaces hosted on claude.ai
```

The colleague finally picks `harbor-extras`. It duplicates no registered name, matches no download folder of Priya's, and avoids the prefix.